Non-blocking polling of a self-hosted Claude Managed Agents work queue is requested in Python with `None`, since 0 lies outside the accepted numeric range of 1 to 999. By the same range, 1000 is too high. The argument that takes this value is `block_ms` on `client.beta.environments.work.poller()`. That method also accepts `environment_id` and `environment_key` for the environment being polled, plus `drain`, `reclaim_older_than_ms` and `auto_stop` to shape how the loop recovers items and ends.